**Q: Created a Claude Managed Agents session in Python. How do I hand it a task?**

Send a `user.message` event to the session. In the Anthropic Python SDK, the method is in the beta namespace, and it takes the session ID plus a list of events:

```python
from anthropic import Anthropic

client = Anthropic()
question = "What's driving Q1 revenue?"

client.beta.sessions.events.send(
    session.id,
    events=[{"type": "user.message", "content": [{"type": "text", "text": question}]}],
)
```

Here `session` is the object that `client.beta.sessions.create` returned. The event's `content` is a list of blocks, and the task goes in a block of type `text`. The agent starts working immediately once the event is sent. To follow what it does, read the session's events with `client.beta.sessions.events.stream(session.id)`.